**We want a workspace on a different encryption key. Which argument do I edit?**

*I thought I could point our existing `anthropic_external_key` at another key by updating its `provider_config`, and the workspace would follow along. This is with the Anthropic Terraform provider.*

No edit will do that for an existing workspace. From the moment any workspace uses an `anthropic_external_key`, that resource's `provider_config` can't be changed. Changing the workspace side doesn't help either, since a key attached to a workspace can't be detached or replaced.

The supported route to a different key is a new workspace created with that key. Grant Anthropic access to the new key first, and then follow the attachment steps for the platform that your provider block uses.